**Grading the reasoning in a legal brief**

A team whose Claude-powered app drafts legal briefs may want to know whether the reasoning is sound, yet find that the standard won't reduce to written criteria a model could apply. A hundred model-assigned scores may then carry less value than a few grades given by a person. The approach is to curate a small subset of cases and have someone grade them manually, accepting that this manual step caps the frequency of eval runs. This method is called a human spot-check.